`budget_reached` is where work pauses when a Claude Managed Agents session (beta `managed-agents-2026-04-01`) arrives at its budget, the hard spend cap measured in list cost. An accepted budget update resumes that work. The update is a raw HTTP `POST /v1/sessions/$SESSION_ID`, and its cap has to be greater than the list cost consumed so far.

```json
{ "budget": { "type": "limit", "max_list_cost": { "amount": "4000", "currency": "USD" } } }
```

That body moves the cap to $40.00, with `amount` expressed in cents.